After four days at a trade fair, Nadia, who buys ingredients for a bakery chain, returns to an overflowing inbox. Before answering a supplier she has to dig out the earlier exchange, check her calendar for the delivery meeting, and recall what her team decided last week.

Claude in Outlook, part of the Claude add-in family for Microsoft 365, is built for this. It triages incoming mail with context from the rest of her work, which helps her sort through the pile. It also drafts replies that reflect prior threads, calendar context and recent decisions, so she does not have to assemble that background by hand. Claude for Outlook has its own listing, separate from the setup for Excel, PowerPoint and Word. Once it is installed, Nadia can ask Claude to triage the new mail and then draft the supplier reply.